Every fragment in a Claude Managed Agents live preview holds incremental text, so displaying a growing reply requires the client to remember what came before. When `event_start` announces an `id`, the client sets up an empty slot for it. When an `event_delta` arrives, its `delta.content.text` is appended under the pair of `event_id` and `delta.index`, and the running text is redrawn. This temporary storage is scratch data, not the final message, and filling it is the accumulate step of the accumulate-and-reconcile pattern.